**Q: Why bother with a profile file on GitHub Actions?**

*Writing a JSON profile feels like extra work. Can't I configure Workload Identity Federation through environment variables and let the Anthropic Terraform provider read those?*

On GitHub Actions, that makes `terraform apply` fail. The command connects twice, first to plan and then to apply. By default, the Claude API accepts a GitHub Actions identity token only one time, so presenting it again on the second connection doesn't work. A federation profile solves this because it saves the access token, and the apply step uses that saved token. Write the profile with your rule, service account, organization and token file, save it as `configs/<name>.json` in the configuration directory, and set `ANTHROPIC_PROFILE` to `<name>`.